Amara starts her master's project next month and has no measurements yet. She would still like to see what an analysis with Claude looks like and try asking a few questions of her own.

Claude Science, a set of plugins and interactive viewers for analyzing data, searching the literature, and exploring results in a Claude chat, provides example sessions for starting without personal data. Amara goes to claude.ai/science and opens one of them.

An example session can become a working chat. She sends a message at the end of the session, and that continues it in her own chat, where she can carry on with further questions. To run an analysis, she needs the **Claude Science: Research and analysis** plugin set, which is added at claude.ai/science as well.